**Surface access as the first consumption gate**

Surface access, meaning which Claude products each person can use, is the first gate for consumption on Claude Enterprise and should be settled before token-level limits. Giving everyone Claude Code and Claude Cowork on day one is the fastest way to generate unexpected consumption. Admins should roll out these higher-intensity surfaces in waves, beginning with the teams most likely to use them productively.